**Two no-Skill runs in evaluation-driven development**

Evaluation-driven development of an Agent Skill runs Claude without the Skill for two purposes. The first is identifying gaps: Claude attempts representative tasks, and the developer documents specific failures or missing context. Three scenarios are then built to test those gaps. The second purpose is establishing a baseline, a measurement of Claude's performance with no Skill. Later evaluation runs, made after instructions are written, are compared against that baseline.